A bookkeeper for a catering firm spends each month-end chasing staff who filed larger expenses without proof of purchase. He wants one list of those items from Expensify instead of opening every report.

The report-builder skill in Anthropic's Small Business plugin supports that request. It describes Expensify as read-only search, covering expense reports, individual expenses, invoices, trips, category-grouped totals and approval-state statuses. Receipt substantiation, meaning whether a receipt backs an expense, is a first-class filter. The skill gives "expenses over USD 75 with no receipt attached" as an example of a real query that makes a useful report, and the bookkeeper can ask for exactly that. Because Expensify is search only, the report lists the expenses and changes nothing in Expensify.